Respond, wait, and only then touch the bucket. That sequence protects your response file, which Anthropic might not read if a workspace's bucket is changed or removed first. It applies to customer-owned storage on Amazon S3 in the Enterprise Frontier Safeguards (EFS) beta, whether you're moving to another bucket or taking the current one off the workspace. The items to answer, and to see closed before proceeding, are the workspace's open Safety Cases.